**New here. I opened Claude Cowork and it says "Setting up Claude's workspace." Did something break?**

Nothing broke, and you didn't do anything wrong. "Setting up Claude's workspace" is an expected message when you start Claude Cowork, the feature on paid Claude plans that handles multi-step tasks such as organizing files or building reports. The message means that Cowork is updating to its most recent version so that any fixes and improvements are applied. It's a status notice about that update, not an error about your account, your files, or the task you want to run.